**Code review: a shell profile that blocks skill sync in Claude Code**

The author wants Claude Code terminal sessions to download the skills enabled for their claude.ai account. They signed in with `/login`, did not set `CLAUDE_CODE_SYNC_SKILLS`, and submitted this profile:

```bash
export DISABLE_TELEMETRY=1
export ANTHROPIC_BASE_URL="https://proxy.example.com"
export ANTHROPIC_AUTH_TOKEN="$TEAM_TOKEN"
export CLAUDE_CODE_DISABLE_NONESSENTIAL_TRAFFIC=1
```

**Baseline.** With `CLAUDE_CODE_SYNC_SKILLS` unset, syncing needs two things together: a `/login` sign-in with a claude.ai account, and feature-flag fetching. The first is satisfied.

**Line 1.** `DISABLE_TELEMETRY` switches feature-flag fetching off, as `DO_NOT_TRACK` does. Taken alone, this line is acceptable on Claude Code v2.1.341 or later, where such a session can still sync.

**Line 2.** This cancels that exception. With fetching turned off by line 1 and `ANTHROPIC_BASE_URL` aimed at a host other than Anthropic's, the session cannot sync.

**Line 3.** `ANTHROPIC_AUTH_TOKEN` stops syncing while `CLAUDE_CODE_SYNC_SKILLS` is unset. `CLAUDE_CODE_OAUTH_TOKEN` and `apiKeyHelper` have the same effect, and so does a profile or federation credential that ranks above the login.

**Line 4.** This one blocks syncing even if the author adds `CLAUDE_CODE_SYNC_SKILLS`. It belongs to a group that the variable does not affect, along with Claude apps gateway sessions, third-party providers such as Amazon Bedrock, bare mode, and sessions started with `--safe-mode`.

**Requested change.** Remove lines 2 to 4 and confirm the version is v2.1.341 or later:

```bash
export DISABLE_TELEMETRY=1
```